Wages earned in one month and paid in the next call for an accrual entry plus a reversal, covering the part of the pay period worked in the earlier month, but only when the owner accrues wages at month end. Whether the owner does so is a question Claude puts a single time, keeping the answer afterward. Most small businesses skip accruals, and introducing them into books with no history of them complicates closing the year, according to payroll-prep, a skill in Anthropic's small-business plugin.